Another instance of Claude is the reader of a Claude Code skill, so the material worth including is whatever would be both beneficial and non-obvious to it. Procedural knowledge, domain-specific details and reusable assets are the kinds of content that would help that instance execute its tasks more effectively. This guidance opens the editing step, Step 4, of the Skill Creation Process defined by the skill-development skill in plugin-dev (GitHub repository anthropics/claude-plugins-official).